A crossword-hint tool should be free to look anywhere on the web. Its config generator writes every unset list as `[]`, and saving the agent fails with a 400 `invalid_request_error`.

In Claude Managed Agents, an empty array is not a way to say "no restriction". Both `"allowed_domains": []` and `"blocked_domains": []` are rejected on a `web_search` or `web_fetch` entry, because a list that is present must hold at least one domain. An unrestricted tool is expressed by omitting the field or by sending `null`.

The generator should therefore drop the key, or emit `null`, whenever the list has no items. This entry in the `configs` array of `agent_toolset_20260401` sets no domain list of its own:

```json
{
  "type": "web_search",
  "name": "web_search",
  "enabled": true,
  "allowed_domains": null
}
```